**Sprites in the Claude Marketplace**

Sprites is a plugin listed in the Claude marketplace under the tagline "Let Claude manage your Sprites." The thing it manages, a Sprite, is defined in the listing as "a hardware-isolated execution environment for arbitrary code: a persistent Linux computer." That definition has three parts. The isolation is at the hardware level, the code may be arbitrary, and the environment is a Linux computer that persists.

The listing also says why someone working with Claude would want one. It claims that, when working with Claude on an idea, Sprites are the simplest answer to the question "where should I run a blob of code". That judgment of simplicity is the listing's own claim.

The plugin works through an MCP server, which supplies a set of named tools. According to the listing, this server gives the user full access to create and manage all of their sprites, and it does so "in a safe way", again in the listing's words.

Three of the server's tools concern the sprites themselves rather than what happens inside them:

- `create_sprite`
- `destroy_sprite`
- `list_sprites`

These lifecycle tools cover the beginning of a sprite, its end, and the inventory of sprites in between. Their names put the verb first and the noun second. The listing offers an "Add to Claude" link for the plugin.